On a small design team, the notes from client calls depend on someone remembering to ask for them. On busy days nobody does, and the transcript that the call recorder posted sits in the project channel untouched.

Proactive replies in Claude Tag remove that dependency. The channel setting is called Respond automatically. While it is on, Claude picks up each transcript post that tags it, so no one on the team needs to type @Claude. The tag comes from the recorder, which includes @Claude in every transcript post. The team also gives Claude the write-up as a standing responsibility, an instruction sent once in the channel. Claude then posts the decisions and action items in the transcript's thread even though no person tagged it.